**`tool_use_input_max_bytes=-1` for Claude Science transcripts**

`tool_use_input_max_bytes=-1` returns tool inputs up to the server maximum (about 1 MiB) and should be passed when fetching Claude Science transcripts from the Compliance API local session messages endpoint (Claude Enterprise only). Claude Science calls connectors (MCP servers) from code in its `repl` tool's `input`, and the 10,000-byte default can cut long code before that call appears. Connector output shows in the matching `tool_result` only where the code printed it.

```bash
curl --fail-with-body -sS -G \
  "https://api.anthropic.com/v1/compliance/apps/sessions/local/$SESSION_ID/messages" \
  -H "x-api-key: $ANTHROPIC_COMPLIANCE_ACCESS_KEY" \
  -H "anthropic-version: 2026-10-21" \
  --data-urlencode "tool_use_input_max_bytes=-1"
```